**Q: I'm fairly new to this. I assumed the Claude Tag API lets me change the plugins on any bundle my organization has. Is that right?**

Not for every Bundle. Anthropic's beta organization API for Claude Tag has an endpoint for this, named Update Bundle Plugins, which replaces the Plugins that a Bundle holds:

```
POST /v1/organizations/claude_tag/bundles/{bundle_id}/plugins
```

The exception is that some Bundles are managed in claude.ai. Sending an update for one of those Bundles returns 400. If you script updates across several Bundles, your code should be ready for a 400 response from the ones that are managed in claude.ai.